**One answer for everyone on the account**

Several people usually work the same customer, and it helps when they all read an identical account of a deal's state. Asking in the account's channel achieves that, provided the CRM is connected to the channel and @Claude has been added there. The response is posted in the thread, visible to the whole account team. This in-thread answering is how Claude Tag handles questions about deal and account state.